**The null row when grouping usage by user profile**

A null `user_profile_id` marks the row for usage that has no customer profile attached, when Usage and Cost Analytics API results are grouped by user profile. Two kinds of usage go there. One is usage that named no profile. The other is usage metered outside requests, with code execution container time as an example. A user profile is the record that represents a customer under Linked billing, part of Claude Platform OAuth, a Beta Service whose endpoints, parameters, and behavior can change.